**Design note: hook and plugin behavior in Claude Code, April 2026**

This note records four changes that affect how we design Claude Code hooks, which are handlers tied to named events, and the plugins that ship them.

**Blocking compaction.** Version 2.1.105 (April 13, 2026) added PreCompact hook support that let a hook stop a compaction. It offered two signals. The hook could exit with code 2:

```bash
exit 2
```

Alternatively, it could return this JSON:

```json
{"decision":"block"}
```

Either one was enough to block the compaction.

**Mistyped event names.** An unrecognized hook event name in `settings.json` once caused Claude Code to ignore the entire file. Version 2.1.101 (April 10, 2026) removed that consequence, so one bad event name no longer took the file's other settings down with it.

**Managed environments.** Also in 2.1.101, hooks from plugins that managed settings force-enable were allowed to run when `allowManagedHooksOnly` is set. The condition matters: the change described plugins force-enabled by managed settings, so that is the route our design relies on wherever `allowManagedHooksOnly` is in force.

**Background monitoring.** A plugin that needs something watching in the background has a dedicated mechanism. Version 2.1.105 added background monitor support through `monitors`, a top-level key in the plugin manifest. A monitor declared there auto-armed at session start or when a skill was invoked.